A bad expression sent to the example tool in the Claude Cookbook "Tool evaluation" notebook (September 10, 2025) comes back as text beginning with `Error: ` followed by the exception message, and the caller sees no raised exception. A valid expression also yields text, because the value goes through `str(result)` before being returned. Both behaviors belong to the Python function `calculator`, whose `eval` is a demonstration device that production code should replace with a safer option like a math expression parser.

```python
def calculator(expression: str) -> str:
    try:
        result = eval(expression, {"__builtins__": {}}, {})  # noqa: S307
        return str(result)
    except Exception as e:
        return f"Error: {str(e)}"
```